"Can we treat this ID as permanent?" asks a developer on a wedding-planning app, who wants to build cache keys from the identifier saved when each venue agreed to pay for its own Claude usage.

That identifier is the connection ID in Linked billing, a beta feature of Claude Platform that connects a customer's Claude organization to one of the app's user profiles. It survives some repeat approvals and not others. If a venue linked with `billing:attribution` approves that scope again, the code exchange returns the same connection ID and a new access token, which the app stores. If the venue approves other scopes, such as `offline_access` added to `billing:attribution`, the exchange ends the earlier connection and its OAuth tokens. The app receives a new ID and new OAuth tokens and must store both, so cache keys built on the old ID go stale.